**Two different failures when an agent calls a vendor API**

A sandboxed call in Claude Managed Agents can fail by never connecting, or by connecting and delivering a placeholder where the real key belongs. Each symptom can come from a host left off a different allowlist. No connection follows when the host is absent from the environment's list, which bounds everything the sandbox can reach. A literal placeholder follows when it is absent from the vault credential's list, which bounds where the secret is swapped in. Both lists are named `networking.allowed_hosts`, and they have to agree.